The next run, not an earlier one, is the first to reflect a change in whether a Claude Managed Agents scheduled deployment's agent keeps working during tool calls. That timing follows from how the value travels: every run's session takes a copy of the deployment's `async_tools` field, which can be set at creation or updated later. Enabling the field triggers the same model support check that session creation uses, and so does swapping the agent while it remains enabled.